**Why `git push` can prompt inside Claude Code's sandbox**

Suppose Bash sandboxing is running with auto-allow, the mode that passes most sandboxed Bash commands without a prompt, and Claude Code nonetheless asks before a `git push`. A likely cause is a permission rule in your settings: an ask rule written as `Bash(git push *)` matches that command, and Claude Code can still prompt for it. Matching a Bash deny rule is also an exception to auto-allow, so a command can be blocked for that reason even though it would run sandboxed.